Chen administers a game studio's Google Cloud project, through which the localization team runs bulk Claude jobs. A producer asks him to halt one that was launched with an outdated script file.

For Claude on Google Cloud (Anthropic managed), the request to cancel a Message Batch goes to `claude.googleapis.com`, with the project and the workspace ID in the URL path:

```bash
curl https://claude.googleapis.com/v1/projects/$ANTHROPIC_GOOGLE_CLOUD_PROJECT/locations/global/workspaces/$ANTHROPIC_GOOGLE_CLOUD_WORKSPACE_ID/invoke/v1/messages/batches/$MESSAGE_BATCH_ID/cancel \
    -X POST \
    -H 'Content-Length: 0' \
    -H 'anthropic-version: 2026-10-21' \
    -H "Authorization: Bearer $(gcloud auth application-default print-access-token)"
```

The bearer token comes from `gcloud auth application-default print-access-token`, and the POST has no body. Chen fills in the project, workspace ID and batch ID. He tells the producer that the batch enters a `canceling` state and that in-progress, non-interruptible requests may finish first.